All of a shipbuilder's software reached Claude through Vertex AI, including a tool for cross-checking maintenance manuals. When an engineer read in mid-August 2025 that Claude Sonnet 4 could take in a million tokens, he asked whether the tool could stop slicing manuals into pieces.

The timing depended on the platform. The 1M token context window, which sets how much text a request can hold, launched in beta for Claude Sonnet 4 on August 12, 2025 on the Claude API and Amazon Bedrock only. Vertex AI received the 1M token context window on August 26, 2025, two weeks later. Between those dates, the engineer's choices were to keep slicing or to try the beta on one of the two launch platforms. From August 26, 2025, the larger window was available on Vertex AI, where the tool already ran.